The Commerce reference in the partner-built Zoom plugin (anthropics/knowledge-work-plugins) carries a note about scopes for the Zoom Commerce API. It says scope names are defined per operation and frequently use granular scope names. The endpoint tables in the file list method, endpoint, summary and operation ID, without scopes, and the note directs developers to check the Zoom API Hub operation page for the exact scopes before implementation.